Measurements and instructions from Claude Mythos 5.1 need a fresh look on Claude Mythos 5.2. Compare effort levels again, record cost and latency baselines for the new model, and check carried-over system prompts, skills and other instructions against the guidance for prompts and harnesses designed for earlier models. Response parsing needs attention too, because a request can be declined. Find out why before touching the content: check for `stop_reason: "refusal"` and read `stop_details.category` first.